Raw output from a Claude Managed Agents stream that previews assistant text during generation contains lines such as these:

```json
{"type": "event_start", "event": {"type": "agent.message", "id": "sevt_01abc..."}}
{"type": "event_delta", "event_id": "sevt_01abc...", "delta": {"type": "content_delta", "index": 0, "content": {"type": "text", "text": "Here is the summary"}}}
```

The first line holds no text and only says that a message with this ID is coming. The second supplies the words "Here is the summary" for content index 0, at `delta.content.text`. These are the `event_start` and `event_delta` events of a live preview.